**Five mistaken beliefs about narrowing Claude Tag credentials by path**

Each credential in a Claude Tag Bundle has `path_prefixes`, a list that limits which paths of Claude's requests receive it. The points below apply to credentials added through the Claude Tag API, a beta offered to Claude Enterprise organizations only.

**"`/v1/data` means that folder."** Matching is by leading text, so `/v1/data-2` qualifies too. The form `/v1/data/` restricts the match to paths beneath it, at the cost of excluding `/v1/data` itself.

**"An empty list turns the credential off."** It does the opposite and matches all paths. JSON `null` ends up the same way, because the API stores it as an empty list.

**"A tight prefix secures the secret."** Prefixes don't take over from the service's own permissions. Limit what the secret can do at the service too.

**"Dropping a trailing slash is a cosmetic edit."** Going from `/v1/data/` to `/v1/data` lets the credential match requests it used to miss. Such an update has to include the secret, as does any change to an `auth` setting such as `scope`; otherwise the response is `400` with `credential_auth_required`. The secret is all `headers` with values for `bearer`, `username` plus `password` for `basic`, `key` for `gcp_service_account_key`, and `private_key` for `oauth2_jwt_bearer`. Whatever you send overwrites what was stored.

**"If the API accepted the overlap, I control the outcome."** Take two credentials for one host with prefixes `/v1/` and `/v1/data/`, neither read-only. The API allows the pair, and both match `/v1/data/rows`. Claude Tag sends whichever ranks first in the order of precedence, and when both sit at the same level, picking one isn't possible. An allow entry for the same requests is another accepted overlap to avoid, because in some channels the request can lose its credential.